The Topics list shows everything Claude's memory holds about you. Reach it through Settings > Your Claude by selecting "Manage" next to Your memory, or through Settings > Memory in the older Settings layout. Select a topic to read it, use the edit icon to change it, or choose "Delete" to remove it. A correction made to one topic applies to every conversation from then on. Memory can also be updated from a chat: tell Claude what to remember, change or forget, and the update applies to your next conversation.